A junior developer building an internal inventory page needs to know what details Terraform can report about a plugin marketplace, and which of them might change. The `anthropic_beta_plugin_marketplace` data source in the Anthropic Terraform provider (public beta) exposes nine read-only attributes: `created_at`, `default_installation_preference`, `id`, `last_sync_ended_at`, `last_sync_read_sha`, `name`, `owner`, `source` and `sync_status`.

Three of them are simple to describe. `created_at` is a string in RFC 3339 format, `id` is the marketplace's ID with the prefix `marketplace_`, and `name` is fixed for the plugin marketplace's lifetime, so the label on the inventory page will not go stale through a rename.

```hcl
data "anthropic_beta_plugin_marketplace" "team" {
  marketplace_id = var.marketplace_id
}

output "marketplace_name" {
  value = data.anthropic_beta_plugin_marketplace.team.name
}
```